**Q: Our VP keeps asking whether Claude Code is paying off. Is there a published walkthrough for measuring that?**

Yes. "A quickstart to measuring the return on your Claude Code investment" is a guide by Kashyap Coimbatore Murali, published as `claude_code_roi_full.md` in the anthropics/claude-code-monitoring-guide repository on GitHub. It shows how to set up observability for Claude Code with OpenTelemetry metrics, meaning usage and cost numbers that Claude Code exports while it runs. The walkthrough covers the complete setup, beginning with Prometheus configuration and ending with automated reporting. Its stated aim is to let engineering leadership make data-driven decisions about their investment in AI tooling, which is the kind of question your VP is raising.